**The authentication history page in the Claude Console**

The authentication history page, at `platform.claude.com/keys/workload-identity?tab=history`, shows the deny reason for a failed Workload Identity Federation exchange. It matters because the Claude API's reply to such a failure can be opaque: a `401` response of type `authentication_error` whose message is `Authentication failed`. When an Okta token is rejected with that response, this page is the first place to check.